A comic-book publisher's editor wants to reread by hand whichever script-feedback sessions the automatic review passed over. The console of the self-hosted Managed Agents server gives her only a number, in the form **Last checked 6 of 9 sessions**.

That count comes from risk detection, which reviews agent sessions and flags high-risk ones, and the page goes no further than the count. The sessions are named in the server log, on lines that contain:

- `call failed`
- `no usable reply`
- `session not reviewed`
- `session left out`

A session is left out if it is too large or if the check reached a limit. The developer should also watch the count over time, because a growing gap might mean that the server has lost access to the model.